The TRES Finance server validates every new rollup rule, the kind that aggregates repetitive sub-transactions per interval. It requires `startDate` to be before `endDate`, and it rejects a rule whose `rule` JSON is identical to one the organization already has. The create mutation, `createSubTransactionRollupRules`, also re-checks matching transactions and overlaps and reports them as `validationIssues`. In the TRES Finance plugin for Claude Code, the tres-rollup-rules skill expects the earlier tres-rollup-review gate, which checks candidates before proposal, to have caught these already, but it treats the server as the final authority.